`CLAUDE.md`, the contributor guide of the Anthropic SDK for Python, includes the testing rule "One test per method, not a new file." It applies when a change adds the same support to several methods. In that case the contributor extends one existing test for each method and does not add a new file that re-tests everything.